**Suspicious question: if the test code came from public Python packages, couldn't the agents just compare it against a clean installed copy and spot the planted bugs?**

Anthropic's internal defect-search benchmark removed those copies first. The benchmark plants 130 defects in source code from 14 public Python packages and runs on Claude Managed Agents. Before any agent started, the evaluation deleted installed copies of the corpus's packages from the machine the agents worked on. It also checked that no connection from that machine succeeded. The machine was an isolated virtual machine, and every agent in every configuration used the benchmark's own shell and file tools inside it.